Version 2.0 of the Contributor Covenant and Mozilla's code of conduct enforcement ladder are the two outside works behind the community rules for Anthropic's @claude plugins on GitHub. The Contributor Covenant supplied the text that was adapted, and the Mozilla ladder inspired the Community Impact Guidelines, the graded consequences applied to violations. The resulting document is `CODE_OF_CONDUCT.md`, the Code of Conduct of the anthropics/claude-tag-plugins repository.